`drug_search` is the ChEMBL connector tool that Claude uses to find approved drugs and clinical candidates by therapeutic indication, meaning the disease that a drug is intended to treat. The search uses MeSH disease terminology. The drugs it returns from EMBL-EBI's ChEMBL database come with their development phase, approval dates, and safety warnings. It belongs to the connector's set of six primary tool calls.